**How do I pull per-person Claude usage for my whole org for one day?**

*I'm an admin and want to see how active each employee was yesterday or the day before. Which API call gives me that?*

Use the List User Activity endpoint of the Claude API: `GET /v1/organizations/analytics/users`. For the day you ask about, it returns activity metrics for each user in the organization, and the rows are sorted by email address. Results arrive in pages with cursor-based pagination, so a large organization needs several requests.

```
GET /v1/organizations/analytics/users?date=2026-02-10
```

Two conditions apply: the organization has to be on a Claude Enterprise plan, and the API key needs the `read:analytics` scope. Data typically lags by a day, so very recent dates may not be ready.